Deshawn manages the mailing lists for a charity and suspects that many supporters stopped reading months ago. He wants to group those people together, but he'd like to know roughly how many there are before anything gets saved.

With the Campaign Monitor plugin for Claude, he can ask, "Build a segment of subscribers who haven't engaged in 90 days." A segment is a subset of subscribers that match chosen conditions. The plugin shows his subscriber lists in Campaign Monitor, their custom fields and the segmentation options available. It then previews the segment with an estimated size, which gives him the number he was after. Saving waits for him: the segment is saved once he approves it.